Some 15-20 nodes and 20-30 edges are already on the canvas when a concept-map playground for a codebase or domain opens. The nodes are key concepts carrying short descriptions and real file paths, and the edges are relationships taken from the actual architecture. All knowledge levels start at "Fuzzy", leaving the user to change them. These figures and defaults come from the pre-population guidance in the concept-map template of the playground skill, in Anthropic's Playground plugin.